**Which field in the Claude Admin API tells me that a project tag key is mandatory? I want my tool to avoid removing those.**

There isn't one. The Admin API's project tags beta doesn't say which tag keys are required. An organization owner controls that on the claude.ai tags page, where they can make a tag key required on newly created projects, allow a tag key on chats and sessions, or require it on new chats and sessions.

Your caution is warranted. An Admin API key with the project tag scopes can remove the value of a required tag key, whereas people in claude.ai can change that value but not remove it. Ask an owner which keys are required and guard them in your tool.